**Q: Our B2B app is built on the Claude API. One client company has 200 employees who log in. Since it's called a "user" profile, I need 200 of them, yes?**

One is the right number. A user profile stands for your end customer, and when that customer is a company, the company gets a single profile rather than one for each person who works there. Register the company once with `POST /v1/user_profiles`, and store the returned `uprof_` ID on the company's customer record. Then send that same ID in the `anthropic-user-profile-id` header whenever any of the 200 employees triggers a request, so all of that traffic is attributed to the company.